**Q: Code Modernization plugin telemetry: what triggers it?**

Five small hooks do the counting in the Code Modernization plugin for Claude Code. They run at these moments:

1. When you type one of the plugin's commands.
2. When a turn ends and the counts have changed.
3. When something fails, meaning a tool call errored or a model call ended a turn.
4. When one of the plugin's own scripts raises an error.
5. Once per plugin version on each machine, at the start of a session.

Every hook reports whole numbers only, and the numbers travel through Claude Code's own telemetry.